A video-course platform's test agent presses play on several lessons in turn. Its home-made log reader returns the whole history each time, so nobody can tell which click caused which error.

The browser use tool (`browser_toolset_20260801`) on the Claude API defines two incremental readers. `read_console` returns the tab's log, warning, and error lines. `read_network` returns its requests, with method, URL, status, MIME type, and timing. Each call covers only the entries since the previous read, one per line, so a read after each click shows what accumulated in between. The platform's own browser code collects and returns these entries.

Both are disabled by default, and a supported model such as `claude-opus-5` is offered them only once enabled:

```json
{
  "type": "browser_toolset_20260801",
  "configs": {
    "read_console": { "enabled": true },
    "read_network": { "enabled": true }
  }
}
```